**Update-request line for human-in-the-loop agents on Claude Fable 5.1**

This system prompt line gets more user-facing text from Claude Fable 5.1 in pair programming and other human-in-the-loop work. It states when the model should write and what the text should hold:

```text
Before you start, say in a line what you're about to do; brief updates while you work help the user follow along. Close with a short recap that stands on its own — what you found, what you did, and what's next — so a reader who only sees the last message has the full picture.
```

Add it if updates remain too sparse after you confirm that the client receives them and remove instructions that suppress narration.